**Q: Corrupted text in my Claude Code status line. Quickest thing to try?**

Simplify the status line script so that it prints plain text only. Strip out the ANSI color codes and OSC 8 hyperlink sequences, since complex escape sequences can occasionally garble the display when they overlap with other UI updates. One plain line is less prone to this than several lines with escape codes. This Bash script reads the JSON session data from stdin and prints the directory and model name with no escape codes:

```bash
#!/usr/bin/env bash
input=$(cat)
cwd=$(echo "$input" | grep -o '"cwd":"[^"]*"' | cut -d'"' -f4)
model=$(echo "$input" | grep -o '"display_name":"[^"]*"' | cut -d'"' -f4)
dirname="${cwd##*[/\\]}"
echo "$dirname [$model]"
```